The maintainer of a Claude-powered commit-message generator keeps editing constants in a test script whenever she changes the model, the repeat count or the time limit. She also has `bun` installed and no `node`.

The claude-api skill's eval runner scaffold, `runner-scaffold.mjs`, takes such settings on the command line. A runner is the program that executes an app against each eval case. The scaffold exposes four flags:

- `--variant` for the variant, meaning the version of the app under test, stored in a `baseline` or `v<N>` directory
- `--model` for the model
- `--reps` for repetitions
- `--timeout-s` for the timeout

Her runtime is no obstacle, because the scaffold runs with either `node` or `bun`, whichever is on PATH. After copying it into her repo and filling in `loadCases`, `runCase` and `gradeCase`, she changes flags instead of code.